Anthropic's article "Building AI agents for financial services" (October 30, 2025) argues that adopting AI agents is not the real challenge for most organizations. The harder task, in its view, is building systems that navigate complex regulations, manage real-time risk and protect customer assets, and that do these things while also improving business outcomes.